**Q: Claude can only handle a few papers in a lit review, right?**

Not according to Anthropic. In describing what Claude does for university researchers, Anthropic says Claude can work through literature spanning hundreds of papers. Literature is one of three research tasks that Anthropic names for this group: it also says Claude can refine a methodology section or interpret a dataset. One of Anthropic's sample prompts shows the methodology use, asking Claude to review a grant proposal draft and "suggest stronger evidence for the methodology section."